**`[REDACTED]` in Claude Code permission requests**

`[REDACTED]` replaces a recognizable provider credential token, such as an API key or a personal access token, in the `description` and `input_preview` fields of a permission request relayed by Claude Code v2.1.234 or later. The recipient is a channel, an MCP server that forwards approval prompts. Masking has gaps: Claude Code doesn't mask a secret that lacks a recognizable prefix, or one that spans whitespace, such as a private-key block. Both reach the server unmasked. Channels are in research preview.